**Q: My manager doesn't write code but has to archive a workspace and attach an encryption key on Claude Platform on AWS. Is there a UI for either?**

Both tasks can be done without API calls. Workspaces can be created, updated or archived in the AWS Console. The Claude Console offers the same three workspace operations, provided the person has the Admin role. For encryption keys, your manager can use the Claude Console, where keys can be registered and attached.

The API remains an option if you later automate this. Archiving a workspace is `POST /v1/organizations/workspaces/{id}/archive`, authorized by the AWS IAM action `ArchiveWorkspace`, and registering a key is `POST /v1/organizations/external_keys`, authorized by `RegisterKey`.